**`user_profile_not_billable` caused by the customer's organization**

Two types of customer organization can draw `403 user_profile_not_billable` from the Claude API after linking successfully in Claude Platform OAuth linked billing (beta):

* **Ineligible:** The organization must pay Anthropic directly. Some billed through a cloud marketplace can link, and every request billed to them is then refused.
* **No billing set up:** A new organization can link first. Ask the customer to buy credits, then resend.

You can't see the organization's status from your side, so ask how it pays for its Claude API usage.